Teams on Claude Enterprise that want to take a vulnerability from scan to fix can use a public beta that covers three steps: scanning the codebase, validating what the scan found, and suggesting a patch for the team to review and approve. The scanning step runs on Claude Mythos 5.1. Anthropic offers this product under the name Claude Security.